**How to add a batch tool for Claude on Amazon Bedrock (Python)**

A batch tool lets Claude request several other tool calls through one call. You build it the same way as any other tool, from two pieces: a tool specification and a function that handles the call when Claude makes it. These steps follow the Claude Academy course "Claude with Amazon Bedrock" and assume you already have a dispatcher, `run_tool`, that takes a tool name and that tool's input and runs the matching function.

**Step 1. Write the specification.** It describes a list of invocations, each naming a tool and carrying that tool's arguments.

```json
{
  "name": "batch_tool",
  "description": "Invoke multiple other tool calls simultaneously",
  "input_schema": {
    "type": "object",
    "properties": {
      "invocations": {
        "type": "array",
        "description": "The tool calls to invoke",
        "items": {
          "type": "object",
          "properties": {
            "name": {
              "type": "string",
              "description": "The name of the tool to invoke"
            },
            "arguments": {
              "type": "string",
              "description": "The arguments to the tool, encoded as a JSON string"
            }
          },
          "required": ["name", "arguments"]
        }
      }
    },
    "required": ["invocations"]
  }
}
```

**Step 2. Write the handler.** For every invocation, `run_batch` pulls out the tool name and arguments, hands them to your existing `run_tool`, and appends the output to a list that it returns at the end.

```python
def run_batch(tool_input):
    batch_output = []
    for invocation in tool_input["invocations"]:
        tool_name = invocation["name"]
        args = json.loads(invocation["arguments"])

        tool_output = run_tool(tool_name, args)
        batch_output.append({"tool_name": tool_name, "output": tool_output})

    return batch_output
```

**Step 3. Route calls to the handler.** Add one more branch to `run_tool`, so that a request for `batch_tool` reaches the new function.

```python
elif tool_name == "batch_tool":
    return run_batch(tool_input)
```

Each entry in the returned list has two keys, `tool_name` and `output`, which pair a result with the tool that produced it.